The fallback model, on Claude Platform, is the one that takes over a request after another Claude model refuses it, and the request may need changes first. The `speed` field shows why. With client-side fallback, if the refused request used fast mode and the fallback entry leaves `speed` out, the retry goes at `"fast"`, which returns a 400 error on a model with no fast mode. Anthropic's "Fallback models" reference describes what to change in a request when another model takes it over.